The extended thinking budget should stay fixed for the length of a cached conversation. Extended thinking is the deprecated Claude Messages API mode that sets a thinking budget through `budget_tokens`, on models such as Claude Opus 4.5. When that value differs from one request to the next, the cached messages miss. Choosing one budget when the conversation begins and reusing it on every later request preserves prompt cache hits.